Two cofounders of a wedding-speech drafting tool are setting up diagnostics for their calls to Claude in Microsoft Foundry. One of them searches for a logging switch on Anthropic's side and cannot find it. The other wonders aloud whether turning logs on changes who can see the requests and responses.

Both questions have short answers. Logging for Claude in Microsoft Foundry relies on Azure's logging services, and these are configured within the customer's own Azure subscription, so that is where the cofounders should look. Enabling logging does not give Microsoft or Anthropic access to their content beyond what's necessary for billing and service operation. With logging enabled, they can query and analyze request/response logs in Azure Log Analytics. Anthropic's recommendation is to log activity on at least a 30-day rolling basis.